**Quotes around MCP prompt argument values**

Quotes are needed in Claude Code around any MCP prompt argument value that contains a space. Claude Code splits the text typed after the prompt's name at each space, so an unquoted two-word value is broken apart. Consider this line, which runs a saved room-booking message from an MCP server:

```plaintext
/mcp__rooms__book_team_meeting next Monday
```

The prompt receives only `next`. `Monday` is dropped with no warning, and the message asks for a room on "next", which isn't a date.